**Session died overnight mid hill-climb. Fastest way for the new session to see where things stand?**

Read `narrative.md`. The `/claude-api hillclimb` loop, which improves a Claude app round by round against a fixed eval, keeps that file current so that a resumed session or a returning user gets the state of play in one screen. With the full HTML report viewer, the NARRATIVE panel renders the file for you. Without the full viewer, open `narrative.md` itself.

At the top you will find the status table, which is the per-round record of changes and scores. It is written to disk after every round, even when the run is headless. Below it is a short paragraph on which variant leads and why.